**Responding to a subpoena and managing holds**

When a new subpoena arrives, `/litigation-legal:subpoena-triage` classifies, scopes and plans compliance with it; Claude for Legal calls this agent Subpoena Triage. Four actions on legal holds (issuing, refreshing, releasing and reporting) are available through `/litigation-legal:legal-hold`, the command of the Legal Hold agent. Anthropic distributes the two in the `litigation-legal` plugin, where outputs are drafts that an attorney reviews.